**I like how Claude Code works in my terminal. Is there a way to drive the same thing from my own code?**

Yes, that is what the Agent SDK is for. It exposes the tools, agent loop, and context management that Claude Code itself runs on, and it comes in two forms. The command-line form is `claude -p`, which suits shell scripts and CI/CD pipelines. The library form is a pair of packages, one for Python and one for TypeScript, meant for full programmatic control.

Pick the Python or TypeScript package when your program needs the SDK's structured outputs, callbacks for approving tool use, or native message objects. If a script only needs to hand Claude Code a prompt and collect the response, the CLI form covers it.